# Practice problems: OpenTelemetry export from the Claude API

In these problems, a *destination* is the configuration that tells the Claude API which OTLP endpoint receives its OpenTelemetry spans.

**Problem 1.** A cleanup job deletes destinations through the telemetry destinations API and logs `id` from each response. The team removes the header `anthropic-beta: telemetry-destinations-2026-08-11`. What must the job read now?

*Answer.* It must read `telemetry_destination_id`, which replaces `id` in the response to a delete request.

**Problem 2.** After the same header removal, a monitor needs a destination's last error, the time of that error, and the time of the last success. Which fields hold them?

*Answer.* They are `delivery_health.traces.last_error`, `delivery_health.traces.last_error_at` and `delivery_health.traces.last_success_at`. In the beta, these sat directly under `delivery_health`, without `traces`.

**Problem 3.** A usage query written during the beta sums compaction tokens from `anthropic.compaction` spans and groups them by model. How does it migrate?

*Answer.* Both the model and the token usage should come from the `anthropic.model_request` spans that sit under each `anthropic.compaction` span.

**Problem 4.** An endpoint's log shows a request with `Content-Encoding: gzip` answered by `422`, then an uncompressed request with identical spans, then hours of uncompressed traffic. Is something broken in the API?

*Answer.* No. The API compresses deliveries with gzip. When a compressed request draws a `400`, `406`, `415` or `422`, it resends those spans at once without compression, and it usually leaves that destination's later requests uncompressed for about a day.

**Problem 5.** Would a `503` trigger that same immediate uncompressed resend?

*Answer.* No. A `5xx` response leads to a later retry, a limited number of times.